Putting a stored Claude Managed Agents agent to work means starting a session for it. The TypeScript request identifies the agent by type, ID and version, names the environment through `environment_id`, and includes `async_tools: { type: "enabled" }`. What comes back exposes an `id` and a `status`. The SDK method doing this is `client.beta.sessions.create`:

```typescript
const session = await client.beta.sessions.create(
  {
    agent: { type: "agent", id: agent.id, version: agent.version },
    environment_id: environment.id,
    async_tools: { type: "enabled" },
  },
);
```